Asking Claude in plain language to find an email, draft a reply, organize messages with labels and threads, or list saved drafts relies on the Gmail connector, one of Claude's Google Workspace connectors. The same connector sends, replies to, and forwards mail, with the user's approval requested each time by default outside Auto mode. Attachments are the limit: a request to read what is inside an attached file cannot be met through Gmail, because only the attachment's metadata is accessible.